`/privacy-legal:reg-gap-analysis` is the command for the regulation gap analysis skill in the privacy-legal plugin of Anthropic's claude-for-legal repository. It takes either a regulation name or pasted text. With a name:

```
/privacy-legal:reg-gap-analysis "Colorado Privacy Act"
```

With pasted guidance or regulatory text:

```
/privacy-legal:reg-gap-analysis
[paste guidance / reg text]
```

The skill's description also names requests that should trigger it, including "does [regulation] affect us", "gap analysis for [state privacy law]" and "compliance check against [reg]".